**How do I uninstall Claude Desktop on Debian/Ubuntu, repo included?**

Remove the Claude desktop app for Linux (beta) with apt:

```bash
sudo apt remove claude-desktop
```

Uninstalling the package also takes away the repository entry and the signing key that the package registered. One case needs a second step. If you added Anthropic's apt repository entry yourself, by writing the `deb` line to a sources file during setup, delete that file as well:

```bash
sudo rm /etc/apt/sources.list.d/claude-desktop.list
```